**Competitive comparison in Claude Cowork**

"Build the competitive comparison doc" is a Claude Academy marketing use case for Claude Cowork, listed at 10 minutes. Claude reads a competitor's materials, such as its site, pricing page and recent announcements, against your own positioning doc. It then writes up where you win, where the competitor wins and where the result is a draw. The task produces two files: a PowerPoint deck for the sales team and an Excel workbook holding a feature-by-feature matrix.